Does a chat interface that shows Claude's reply as it is generated have to give up automated tool handling? It does not. Streamed responses are no reason to write a manual agentic loop, in which your own code sends requests and runs the tools. The component that does that looping in the Python, TypeScript, Java, Go, Ruby, PHP and C# SDKs, the beta tool runner, supports streaming.